# `drive()` compared with `SessionToolRunner` in the Sentry autofix quickstart

The Sentry autofix quickstart in anthropics/claude-quickstarts needs a loop that follows a Managed Agents session's events and answers the agent's custom tool, `open_pull_request`. It ships with a hand-written loop in `drive()`. `SessionToolRunner` can take that loop's place:

```ts
client.beta.sessions.events.toolRunner(sessionId, {tools})
```

| | `drive()` | `SessionToolRunner` |
|---|---|---|
| Place in the quickstart | Shipped code | Optional extension |
| Dropped connections | One path serves a first connect, a reconnect and a restarted host | Reconnects dropped streams |
| `budget_reached` and `retries_exhausted` stops | Read from the stream | Not reported |
| The agent's final message | Read from the stream | Not reported |

The last two rows explain the quickstart's choice. It reads the event stream itself because the runner leaves out those two kinds of stop and the final message.

Keeping `drive()` brings an obligation. It always performs the same three steps: open the stream, replay `events.list`, then tail new events. Because of the replay, any new event handling has to be idempotent, meaning that seeing an event again causes no second effect. The existing pattern is the `answered` set, which keeps a tool call from being answered twice.

The quickstart's CLAUDE.md treats the swap as something to raise later. Claude offers extensions only after the base loop works, and asks which the user wants. `SessionToolRunner` shares that list with Outcomes, Seer webhooks, an alert for a lapsed grant, a Slack notification, a feature-flag tool, and a schedule that replaces webhooks.